# Incomplete, invalid and failed: three conditions of a tool call

A client tool in the Claude Messages API is defined by a `name`, a `description` and an `input_schema`, the JSON Schema for its parameters. Claude asks for the tool in a `tool_use` block, and the application replies with a `tool_result`. Three conditions can look alike in a log but call for different handling.

**Incomplete.** While a `tool_use` block streams, its input arrives in deltas of type `input_json_delta`. Each holds a partial JSON string in `partial_json`:

```json
{"type": "input_json_delta", "partial_json": "{\"location\": \"San Fra"}
```

This fragment isn't parseable alone, and nothing is wrong with it. More of the input is still to come.

**Invalid.** A finished call can still break the tool's rules, for instance a `get_weather` call that lacks the required `location`. The application returns a `tool_result` that names the problem and sets `"is_error": true`, which lets Claude try again with corrections. The usual cause is that Claude had too little information about the tool, so during development the remedy is a more detailed `description`. Adding `"strict": true` to the tool definition turns on strict tool use, which makes each completed call match `input_schema`.

**Failed.** A valid call can reach a tool that throws an error as it runs. The application passes the error message to Claude under the same flag:

```json
{
  "type": "tool_result",
  "tool_use_id": "toolu_01A09q90qw90lq917835lq9",
  "content": "ConnectionError: the weather service API is not available (HTTP 500)",
  "is_error": true
}
```

This block goes in the `content` array of a `user` message. Invalid and failed calls therefore share one reply format and differ in the text that `content` reports.